**Q: I'm new to this. Once I say yes to the doc-coauthoring workflow, what will I be asked first, and do I need polished answers?**

Anthropic's doc-coauthoring skill, published in the anthropics/skills GitHub repository, has Claude open its first stage, Context Gathering, with five questions about the document itself, which it calls meta-context:

1. What type of document is this? (e.g., technical spec, decision doc, proposal)
2. Who's the primary audience?
3. What's the desired impact when someone reads this?
4. Is there a template or specific format to follow?
5. Any other constraints or context to know?

Polish isn't needed. The skill tells Claude to let you know that you can answer in shorthand or dump information however works best for you.